**A Claude Fable 5 stream that opens with Claude Opus 4.8's reply**

Sometimes a streaming request to `claude-fable-5` delivers Claude Opus 4.8's text from the very start, with no fallback event among the server-sent events. One cause is timing: the safety classifier blocked the request before the client had received any output, so the retry took place out of sight. The final message's `usage.iterations` still shows whether a fallback model served the turn. This invisible retry is how server-side fallback behaves on a pre-output block, using the Messages API `fallbacks` parameter (beta, on the Claude API and Claude Platform on AWS).